An integration engineer tried to give Claude Code's transcript folder the fixed name `team alpha`. She placed the value in the `env` block of a settings file, and Claude Code carried on using the name derived from the working directory.

Two things went wrong with `CLAUDE_CODE_PROJECT_DIR_NAME`, the variable that names the directory for transcripts and auto memory on Claude Code v2.1.234 or later.

First, the value must be 1-64 letters, digits, hyphens, or underscores, and it must not be a Windows device name such as `con`. Her space breaks that rule, and Claude Code ignores any other value and uses the derived name.

Second, Claude Code reads the variable once at startup from the shell environment that starts `claude`, so a settings file's `env` block can't set it. It also needs `CLAUDE_CONFIG_DIR`:

```bash
CLAUDE_CONFIG_DIR=/srv/tenant-a CLAUDE_CODE_PROJECT_DIR_NAME=team-alpha claude
```